Half-empty rows are breaking the review screen at a beekeeping-advice app. The screen lists each message Anthropic asked about, with a user column and a link to the conversation, and it assumes both are always filled.

Enterprise Frontier Safeguards (beta) makes no such promise for the `transcripts` entries of a Safety Case file, Anthropic's JSON investigation request. Three gaps are possible. `object_key` is `null` when Anthropic kept no copy. The Transcript object that a key points to can be absent from the bucket. And `user_profile_id` can be left out even if the app sent a user profile.

Plain Python can build rows that survive this:

```python
for entry in case["transcripts"]:
    message_id = entry["item_id"]
    profile = entry.get("user_profile_id")
    key = entry.get("object_key")  # may be None; fetching may find nothing
```

`item_id` is the message's ID, the same `id` that the Messages API response carried, so it can label a row that lacks everything else.